Three workspaces were created for a bike-sharing app's Claude Console organization: staging, production and support. The weekly cost export lists four IDs, and the fourth has real spend against it.

The likely candidate is the default workspace. It has its own `wrkspc_` ID like every other workspace, and the Usage and Cost Analytics API (beta; `/analytics/usage` and `/analytics/cost`) puts that ID in `workspace_id` on its rows.

To confirm, the developer passes the unfamiliar ID to Get Workspace. The default workspace returns:

```
"name": "Default"
```

Once confirmed, the ID works as a filter like any other. Putting it in `workspace_ids[]` and grouping by a dimension such as `model` shows what the default workspace's traffic consists of. These requests use an Admin API credential and carry `anthropic-beta: analytics-usage-cost-2026-08-24` plus an `anthropic-version` header.